**Putting a private codebase in front of the agent**

Theo builds a mobile game, and its source lives in a private GitHub project. He wants an agent to look through the code for leftover debug flags, but his earlier trial only ever involved a public sample project.

A `github_repository` resource on a Managed Agents deployment mounts a repository into each session's container. It goes in the `resources` array of the Claude API's beta `POST /v1/deployments` request. The entry takes the repository's GitHub `url` and an `authorization_token`, the GitHub token used to clone it. That token is required for private repositories and optional for public ones, so Theo must now supply it.

```json
"resources": [
  {
    "type": "github_repository",
    "url": "https://github.com/example-studio/tile-quest",
    "authorization_token": "GITHUB_TOKEN"
  }
]
```

With no `mount_path` given, the path defaults to `/workspace/<repo-name>`, here `/workspace/tile-quest`.